**Q: I'm sponsoring an MCP SEP that's ready. How does it get in front of the Core Maintainers?**

As sponsor of a Model Context Protocol (MCP) Specification Enhancement Proposal (SEP), first verify that the pull request description links to the sponsorship decision and the prior discussion. Then set the status to `in-review`. Submission to the SEP review queue at https://voting.modelcontextprotocol.io/p/seps is done by the working group's lead (the WG Lead) or by the sponsoring Core Maintainer. Timing is in the hands of the release managers, who schedule reviews during the release cycle's review window. Both you and the author may present the proposal.